**Maintenance log: host A leaves, host B takes over the certificate**

A Claude Enterprise MCP tunnel runs on two Docker Compose hosts. Host A is the first host, which ran setup and renews the server certificate. Host B is an added host that uses A's certificate and certificate authority (CA). This log follows the required order for removing A.

**09:00, record.** CA fingerprints are written down for both installs.

**09:15, move the CA.** This step applies because a first host is leaving while an added host that uses its certificate stays. All of A's `data/` except `connect-token` is copied to B with the same owner and mode. The transfer copy is deleted and the backup of `data/` is kept. The daily renewal moves to B, and both containers are created again on B.

**09:40, test.** An organization member finds the connector in their connector settings in claude.ai, clicks **Connect** to sign in, and asks Claude to use one of its tools. The `mcp-proxy` log is read within 2 minutes of the call. A general test on several hosts repeats the call until each log shows a new line. A removal names its target, a remaining install, so the calls repeat until B's log shows success.

**10:00, stop.** A's containers are stopped and removed.

**10:10, revoke.** An Owner revokes A's tokens. The CA stays, because B uses it.

**10:20, delete credentials.** After confirming that the CA is on B, the administrator works on A only and gives the full path, which protects other directories named `data`:

```bash
sudo rm -r /path/to/mcp-tunnel/data
```

The deletion keeps a new install from using the CA again. The backup remains until no install uses that CA. Had B shared A's connect token, replacing it on B would have been the closing entry.